**Q: Did the Claude Go SDK drop `ClearAt` in v2? `BetaMessageParam` has no such field, and `BetaMessageParamClearAt` is undefined.**

`ClearAt` was relocated, not dropped. Go SDK v2 (API version `2026-10-21`) makes `BetaMessageParam` a union with one type per role, and both `ClearAt` and `OutputConfig` now live on `BetaSystemMessageParam`, the type for beta system messages. Set or read them there.

The related type was renamed to match. What was `BetaMessageParamClearAt` now has a name beginning with `BetaSystemMessageParamClearAt`, and the same prefix change applies to its constants. Search your code for the old prefix, replace it with the new one, and move the field assignments onto the system message type.